# Streaming a tool-using conversation with the TypeScript tool runner

The tool runner in the Claude TypeScript SDK (`@anthropic-ai/sdk`) is a beta helper that calls Claude, executes the tools Claude asks for, and continues the conversation. Adding `stream: true` to `client.beta.messages.toolRunner(...)` lets an application watch each turn as it is generated.

A tool is described with `betaZodTool`, imported from `@anthropic-ai/sdk/helpers/beta/zod`. It takes a name, a description, a Zod `inputSchema` and an async `run` function. On SDK 0.136.0 and later it also accepts `eager_input_streaming: true`, which makes the tool's input stream while Claude writes it.

```typescript
import Anthropic from "@anthropic-ai/sdk";
import { betaZodTool } from "@anthropic-ai/sdk/helpers/beta/zod";
import { z } from "zod";

const client = new Anthropic();

const getWeather = betaZodTool({
  name: "get_weather",
  description: "Get current weather for a location",
  inputSchema: z.object({
    location: z.string().describe("City and state, e.g., San Francisco, CA"),
  }),
  run: async ({ location }) => `72°F and sunny in ${location}`,
  eager_input_streaming: true,
});

const runner = client.beta.messages.toolRunner({
  model: "claude-opus-5-6",
  max_tokens: 64000,
  tools: [getWeather],
  messages: [{ role: "user", content: "What's the weather in Paris and London?" }],
  stream: true,
});

for await (const messageStream of runner) {
  for await (const event of messageStream) {
    if (event.type !== "content_block_delta") continue;
    if (event.delta.type === "text_delta") process.stdout.write(event.delta.text);
    if (event.delta.type === "input_json_delta") process.stdout.write(event.delta.partial_json);
  }
  const message = await messageStream.finalMessage();
}
```

Two loops are needed because the runner has two levels. Iterating the runner gives one stream per runner iteration, and iterating that stream gives its events. Once the events are exhausted, `finalMessage()` resolves to the finished message for that turn, which is where an application reads `stop_reason`.

Both kinds of output arrive as `content_block_delta` events and differ by `delta.type`. Prose is a `text_delta` with its characters in `delta.text`. A piece of tool input is an `input_json_delta` with its characters in `delta.partial_json`, and with eager input streaming these pieces are delivered immediately. The example shows only the basic structure; error handling and `stop_reason` checks belong around it.